**Q: I've been a backend engineer for years. Now that AI writes code so quickly, I assume design matters less and shipping speed is what sets you apart. Does Anthropic's builder training agree?**

It argues the opposite. Claude Academy's course "AI Fluency for Builders" holds that when AI makes implementation fast, the user experience becomes the differentiator. Design gains weight as the coding step speeds up. For that reason the course treats design literacy as a core builder skill. Its Lesson 7, "Discernment for user experience", teaches builders to apply hierarchy, user flows, accessibility and feedback patterns when they specify what AI should build.